Keep-alive caching on the Claude API pairs the 5-minute prompt cache with a `max_tokens: 0` request that resends the unchanged prefix every 4 minutes. Anthropic compared it with the 1-hour cache on Claude Fable 5.1 and Claude Fable 5.2. On a 20-issue triage job, keep-alive was the cheaper of the two with no pauses, with 10% of turns paused, and with a 6-minute pause on every turn. The result reversed on a 5-issue subset with 45-minute pauses, where the 1-hour cache cost less on both models.